**Q: I've been using updatedMCPToolOutput in my Claude Code hooks to rewrite tool results. Is that still the right field, and why does it do nothing for Bash?**

`updatedMCPToolOutput` replaces output for MCP tools only, so a built-in tool like `Bash` is outside its reach. Prefer `updatedToolOutput` in your `PostToolUse` hook. It replaces the tool's output before it is sent to Claude and also works for built-in tools. The value must match the tool's output shape.

One environment limits both fields. In a Cowork cloud session, Claude Code ignores `updatedToolOutput` and `updatedMCPToolOutput` for some tools, such as `AskUserQuestion` and `ExitPlanMode`, and Claude then reads the original result.